**From a browser chat to a shipped product**

Software that has Claude built in must send structured requests, supply tools, allow actions on real systems, and keep that loop running whether it serves a single user or a million of them. A browser chat works differently, since it answers the question and stops. Bridging the two is the purpose of the Claude Platform. Building on it is its own skill, separate from prompting: the developer has to understand what a request contains, how an agent decides what to do, and where the costs and limits live.